**Finding the process that blocks an MCP OAuth sign-in**

To free a port so Claude Code can receive an OAuth callback from a remote MCP server, first identify what is using it. Windows users run `netstat -ano | findstr :<port>`; elsewhere the command is `lsof -ti:<port> -sTCP:LISTEN`. Once the process has been stopped or has finished by itself, retry the sign-in, which can be done by choosing the server in `/mcp`. These steps resolve the Claude Code error `OAuth callback port <port> is already in use`.